The library-catalog search behind a reading-club assistant has three outcomes: a list of titles, an empty string, or an exception when the database is down. The C# developer wants the agent to hear about all three.

The search is a custom tool in Claude Managed Agents (beta), so the client reports its output with a `BetaManagedAgentsUserCustomToolResultEventParams`. Substitute a placeholder such as "(no output)" for empty text. When the tool throws, send the failure message as the text with `IsError = true`; the agent reads that text.

```csharp
string text;
bool failed = false;
try { text = RunCustomTool(call.Name, call.Input); }
catch (Exception ex) { (text, failed) = ($"{call.Name} failed: {ex.Message}", true); }
BetaManagedAgentsEventParams result = new BetaManagedAgentsUserCustomToolResultEventParams
{
    CustomToolUseID = call.ID,
    Content = [new BetaManagedAgentsTextBlock { Text = string.IsNullOrEmpty(text) ? "(no output)" : text }],
    IsError = failed,
};
await client.Beta.Sessions.Events.Send(session.ID, new() { Events = [result] });
```

`call` is the tool-use event, and `RunCustomTool` is the developer's function.